`anthropic_beta_claude_tag_bundle_target` represents a Bundle target in the Anthropic Terraform provider, meaning the attachment of a Bundle to a Slack channel or workspace in Claude Tag. Destroying the resource detaches the Bundle from that channel or workspace. If you want the attachment to survive while Terraform stops tracking it, use a `removed` block, or run `terraform state rm` before deleting the resource block. The Claude Tag API is a beta feature, and only Claude Enterprise organizations have access to it.